An engineering lead is deciding whether to put a week of tutorials on a new hire's onboarding plan. He wants to know what the person will come away with and whether the lessons can be taken in any order.

The foundations sequence of the Claude Agent SDK cookbook, in Anthropic's claude-cookbooks repository, covers five areas. It teaches core Python SDK fundamentals through `query()` and the `ClaudeSDKClient` and `ClaudeAgentOptions` interfaces. It shows tool usage from basic WebSearch up to complex MCP server integration. It covers multi-agent orchestration with specialized subagents, enterprise features that use hooks for compliance tracking and audit trails, and integration with external systems via the Model Context Protocol (MCP).

On order, each recipe builds upon the previous one and adds new concepts, so the new hire should begin at recipe 00, The One-Liner Research Agent, and move forward.